Aiko is a test engineer competing in the Agent Battle workshop, where an agent on Claude Managed Agents mines diamonds in Minecraft. The quick scoring check says her configuration gets some decisions wrong, and she wants to find where those checks are kept.

They are in `harness/`, in the `agent-battle/` directory of Anthropic's `anthropics/cwc-workshops` repository. That directory contains four things: logging, the `--eval` probes, `verify.py` and a Messages-API reference. The probes are single-turn decision tests, and this command runs them:

```bash
python3 my_agent.py --eval
```

It takes about 30-60 seconds, scores the configuration on the probes and reports which ones it gets wrong. No Minecraft run is involved, so luck in finding ore veins plays no part, and feedback arrives faster than a 5-minute run. Aiko looks in `harness/` for the probes and makes her changes in the `AGENT = dict(...)` block of `my_agent.py`.